Two questions come with every Claude API request that an app's operator service account, the non-human account allowed to bill linked customers, sends in Linked billing (beta): which customer is it for, and who pays? Payment is settled in the body by the `billing_policy` field. The customer is identified in a header that names their user profile, the developer's record for that customer. That header is `anthropic-user-profile-id`:

```
anthropic-user-profile-id: <the customer's user profile ID>
```